Shutting off every desktop extension (local MCP server) for an Enterprise organization's Claude Desktop accounts starts with enabling the allowlist. In **Organization settings > Connectors**, the admin switches on the toggle labeled **Limit the desktop extensions that your team can install on their desktop.** That step alone turns off directory extensions missing from the list, and any installed from an `.mcpb` file, at the next check. The admin then chooses **Block all desktop extensions** and confirms with **Block all** in the **Block all desktop extensions?** dialog. This control is in beta and works with Claude Desktop 4.29.0 or later.